Portfolio AI Readiness (ai-readiness), a skill in the private-equity plugin of Anthropic's financial-services GitHub repository, holds that "The binding constraint is almost always data, not models." A binding constraint is the limit that actually holds a project back. The skill gives a concrete test: if a portfolio company can't produce a clean customer list, AI isn't its first project, and a data cleanup is. Claude is instructed to say so plainly when it assesses such a company.